**Getting to the session list after clearing a draft**

Tomás maintains a mobile app and often deletes a half-written prompt in Claude Code, then wants to check on his other running tasks. He got used to tapping the left arrow twice, because the first tap right after clearing the prompt didn't take him there.

The screen he wants is agent view, a research preview feature that lists all background sessions, meaning full Claude Code conversations that keep running without a terminal attached. Claude Code v2.1.337 shortened the route: one press of `←` opens agent view right after you empty the prompt or move through prompt history. Before that release, a second press was needed to confirm.

On v2.1.337 or later, Tomás can clear his draft and press `←` once. On an earlier version, his double tap is still needed. After he opens agent view this way, `Esc` returns him to the conversation.